**Could someone show me a curl command for the older Admin API call that lists a tunnel's certificates? I maintain an existing integration and want to test it by hand.**

Here is a call to the beta endpoint List Tunnel Certificates, with your MCP tunnel's ID in `$TUNNEL_ID`:

```bash
curl https://api.anthropic.com/v1/organizations/tunnels/$TUNNEL_ID/certificates \
    -H 'anthropic-version: 2026-10-21' \
    -H 'anthropic-beta: mcp-tunnels-2026-05-19' \
    -H "Authorization: Bearer $ANTHROPIC_API_KEY"
```

The `anthropic-version` header is optional. Since this endpoint is deprecated, existing integrations work with the `mcp-tunnels-2026-05-19` header and the `org:manage_tunnels` scope only during the migration window, after which it will be removed. Its replacement is `/v1/tunnels` on the Claude API.